**Q: Is there a way to check my cma-dispatcher install before going live, and to see which version I have?**

`cma-dispatcher`, the Kubernetes dispatcher for Claude Managed Agents environments, has a command for each:

```sh
cma-dispatcher preflight
cma-dispatcher -version
```

`preflight` runs the install checks using your own kubeconfig, and it exits non-zero with one sentence per failure, so each problem is reported separately. `-version` prints the version and exits before any configuration is loaded, which means it works with no environment key and no cluster. For a dispatcher that is already running, look at the logs: `serve`, the subcommand that runs the dispatch loop, writes the same version in its first log line.